**I remember the Ruby SDK adding a way to delete Admin API keys. Why can't I find it after upgrading to 2.24.0?**

It was removed. Anthropic Ruby SDK 2.21.0, released on 2026-12-14, added reading, updating and deleting Admin API keys. A week later, version 2.24.0, released on 2026-12-21, removed the endpoint that deletes Admin API keys.

The removal named only the delete endpoint. The other key features that 2.21.0 introduced were reading and updating Admin API keys, listing Admin API keys, filtering the API key list by type and principal, and `key_type`. Any code you wrote against 2.21.0 that deletes an Admin API key depends on the endpoint that 2.24.0 took out.